**Q: Is there a way to turn off Auto mode only when a particular sensitive connector is attached? Claude for Government admin here.**

Not for one connector alone. The **Auto mode** setting on the Config page, which Cowork shows to members as **Automatically approve**, can't be disabled for a single connector.

If the goal is to keep Claude from using certain tools of a connector that an administrator added, switch those tools off under **Tool policy** on the Config page. A tool that is off is blocked, and users' controls for it are locked. Tools not listed in the policy, including ones the server adds later, have no organization rule, so the user's own choices decide whether Claude asks first.